**Q: Claude Enterprise Analytics API for the Office add-ins: company-wide totals only, or more granular?**

More granular. For Claude for M365 (Claude for Excel, PowerPoint, Word, and Outlook), the Claude Enterprise Analytics API exposes usage aggregates at three levels: per user, per surface, and per organization. You can report on the organization as a whole, split usage by surface, or look at aggregates for individual users, and load those figures into your BI or reporting pipeline.

These aggregates cover deployments where people sign in directly with their Claude accounts. With Amazon Bedrock, Google Cloud Vertex AI, Microsoft Foundry, or an LLM gateway in the path, usage is tracked in the cloud provider's billing console and the gateway's logs instead. For aggregation windows, see the Claude Enterprise Analytics API reference guide.